**Q: I already use prompt caching with Claude, so I assumed my huge conversation history isn't really being sent each time. Is that wrong? What would message threads add?**

That assumption is wrong. Prompt caching on the Claude API saves the model from reprocessing the prefix, but every call still uploads the whole conversation for the API to validate and tokenize again.

Message threads address that remaining work by keeping the conversation on the server, so you don't have to resend it. After the first call creates the thread, later calls send only their new messages with the previous response's ID. The benefit matters more as a conversation fills with images, documents, or hundreds of tool results. Threads don't cache the prompt for you, so keep `cache_control` on every request to get both effects.